An engineer building a customer-support agent for a router maker wants it to read only the company's help site. He copies the address from his browser, `https://example.com`, and adds `*.example.com` for good measure. The agent update comes back with a 400 `invalid_request_error`.

The `allowed_domains` and `blocked_domains` lists for `web_search` and `web_fetch` in Claude Managed Agents take plain hostnames. `example.com` is valid. A scheme (`https://example.com`), a port (`example.com:443`) and a wildcard (`*.example.com`) are all rejected. The wildcard is also unneeded, because a listed domain covers its subdomains.

```json
{ "type": "web_fetch", "name": "web_fetch", "enabled": true, "allowed_domains": ["example.com"] }
```

Two details need no cleanup. Matching is case-insensitive, so `Example.com` works the same way, and a single trailing `/` is ignored. The entry above belongs in the `configs` array of `agent_toolset_20260401`.